# Reading an `oncall-handoff` report in order, as the incoming oncall

A report built on the `oncall-handoff` template in Anthropic's claude-tag-oncall plugin puts the most pressing material at the top. This is the sequence for the parts that tell an incoming oncall what to do next.

**First, the header.** It names the rotation, the window's start and end with timezone, and the outgoing and incoming oncall. The tag "partial, as of HH:MM TZ" is present only when the window hasn't ended.

**Second, Start here.** One line gives the single most important item, its next step and the thread link. The template allows one item there, never a list.

**Third, the TL;DR.** Two short, joke-free sentences, readable without context, cover three things: any degradation right now, the likeliest next page, and the one open item not to drop.

**Fourth, Open items.** These run from most urgent down, one line apiece:

```
- <item> — <next step, imperative> — <who, plain-text name/team> — <thread link>
```

The link leads to the Slack thread where the item was handled, with the incident channel added when one exists. A marker of *(carried, still open)* or *(carried, dormant — unchanged since `<date>`)* identifies an item carried forward; when there is no previous report, the markers are omitted. Any workaround that is holding the system together appears in this list, with a statement of what removes it and when.

**Last, after Incidents and Alerts and pages, Notes for next oncall.** The entries are dated, concrete and short. They cover things like planned maintenance, a flaky dependency to distrust, a customer mid-migration, or a runbook step that turned out wrong, with the correction. If the outgoing oncall fielded enough requests to make a pattern, one line records it, as in "access requests ×4, all for the same dashboard `<link>`".